**Confirming that a client's resource code works**

After adding resource reading to the client in Claude Academy's Model Context Protocol (MCP) example application, a developer can check it from inside the application. Two results indicate success. An autocomplete list shows the resources available from the MCP server, and choosing one puts its contents straight into the prompt. The trigger for the list is the "@" character followed by a resource name, as in "@report.pdf".